**Q: Our "actual" hours look suspiciously like our standards. Can the claude-for-manufacturing consolidated dataset spot that?**

Yes. Many ERPs close an operation by posting its standard instead of the time it took, so `actuals_confidence` is either `recorded` or `probable_standard`, the backflush check. Two tests run in code, and either sets the flag. In the first, actual run hours divided by quantity matches the routing's run standard for that part and operation within 1%, once both are in the same unit; that conversion is done for this comparison only, is shown, and is never written back to either tab. In the second, two or more work orders for the same part and operation agree on run hours per unit within about 1%. The contract's reasoning is that "Real shop time is not that tidy."